The head of patents at a manufacturer already keeps every due date in dedicated docketing software, and he worries that a second tracker would produce a competing set of dates. The `/ip-legal:portfolio` skill, part of the IP Counsel plugin in Anthropic's claude-for-legal repository, addresses this in its initialise mode, which builds the `portfolio.yaml` register of assets and deadlines.

When an IP management system such as Anaqua or CPA Global is connected, the skill tells Claude to pull the portfolio through that integration. The IP system is treated as the authoritative source. The register mirrors it and adds no deadlines that the system doesn't already have. His docket therefore stays the reference, and the skill's role is to organize and surface that system's data rather than to replace it. The pull depends on the system actually being connected.